**How do I assert on a value in a Claude Code mod test? And how do I check that something is *not* equal?**

The test kit for Claude Code mods, imported from the `claude-code/testing` module, includes an `expect` function with its own set of assertions. `toBe`, `toEqual` and `toHaveLength` are examples. You wrap the value you're checking in `expect(...)` and put the assertion after it. To check the opposite, insert `.not` before the assertion.

```typescript
import { expect, test } from 'claude-code/testing'

test('the command replies ok', async ($, on) => {
  const answer = await $.command.run({ command: 'hello', args: '' })
  expect(answer.text).toBe('ok')
  expect(answer.text).not.toBe('')
})
```

Save the test in a file whose name ends in `.test.ts` anywhere in the plugin directory, then run `claude plugin test` from your shell.